**First code change when outgoing requests are invisible**

A team moving its agent to Claude Fable 5.1 wants to stop losing reasoning to history edits, which this preserved-thinking model detects, but the agent saves nothing of what it sends to the Claude API. Fixes to prompts, tools or truncation come later. Comparing consecutive requests, replaying them for the API's diagnosis and proving each fix all rest on recorded bodies. The first diff the team writes is therefore the one that adds request-body capture.